A senior banker reviewing a four-slide company deck notices millions on one page, billions on the next and a label cut off at the edge. The fsi-strip-profile skill, part of the investment-banking plugin in Anthropic's anthropics/financial-services repository, has a quality checklist that applies to all slides of a strip profile, its term for a company profile, and it covers both problems.

On appearance, the checklist requires no text overflow or cutoff, consistent fonts and colors throughout, and charts that render correctly. On content, it requires actual data with no placeholder text, consistent scaling ($mm or $bn, not mixed) and cited sources. The final item is investment banking quality, which the skill describes as "GS/MS/JPM standard". For overflowing text, the skill's instruction is to reduce the font size by 1pt and re-render.